Comparing a plugin version with its siblings shows whether its content scan could not run or the Claude Plugins API cannot supply results at the moment. While results are unavailable, all scanned versions in one response look alike, completed ones included. Wait a few minutes and reread, then list the versions, following any new result. One other scanned version with a different reading means that this version needs a new scan. Without one, hold off on uploading and repeat the check. The reason under diagnosis is `scan_unavailable`, written with hyphens under the `ce-plugins-2026-09-01` beta.